Marisol is a developer at a small logistics firm, and she is sketching an MCP (Model Context Protocol) server. Her whiteboard lists three kinds of needs: things the AI should do by itself, data her app should pull in, and shortcuts dispatchers should launch by hand. She wonders whether all of these are built the same way.

They are not. An MCP server has three core primitives, meaning its basic building blocks, and a different part of the application stack controls each one. Claude controls tools. The application controls resources. The user controls prompts. Marisol can sort her whiteboard along those lines: actions Claude should choose to take become tools, data her application code fetches becomes resources, and the shortcuts dispatchers trigger become prompts.